**Am I right that the commerce-agents reference MCP servers only listen locally out of the box?**

Yes. The reference MCP servers in the anthropics/commerce-agents repository bind to loopback, the network interface reachable only from the same machine. There is one exception: an environment variable can state that an authenticating gateway is in front of the server, and only then is the loopback requirement lifted. The check is done in code by `enforce_local_only_bind` in `commerce_common/mcp_server.py`, which sits under `commerce-common/commerce_common/` in the repository. If that variable is absent, the server stays on loopback.